Business Websites by Sitelas, a Claude marketplace plugin for building and running a business website from Claude, is aimed at local businesses. Its listing names the ones it has in mind: plumbers, electricians, HVAC, roofers, handymen, painters, landscapers, movers, auto shops, spas, gyms and clinics. The list is open-ended, since it closes with "other local businesses."